A personal scheduling assistant stamps the current time into its system prompt on every call, which seemed harmless. After the app moved to Claude Sonnet 5.5 on the Claude API, its conversations stopped keeping their earlier reasoning.

Claude Sonnet 5.5 has preserved thinking: each `thinking` block's `signature` records the top-level `system` prompt, the `tools` and all earlier messages, and the API requires a match when the block is replayed. A timestamp that changes per request is an edit to `system`.

The developer should read the prompt assembly code and ask whether anything in `system` or in the first user message is computed per request. The usual suspects are the date or time, working directory, an account or user line, git status, memory or instruction files re-read from disk, feature flags, model or client version strings, and a token or turn counter. An accidental edit, such as a timestamp that nobody needed, is removed outright.